**Building polls, games and collaboration tools for Zoom meetings**

A developer who wants meeting participants to vote in a poll, play a game or use a shared tool without leaving the Zoom meeting interface needs a Zoom App that runs inside the Zoom client. Guidance for that kind of project ships with the Zoom plugin, a Claude plugin for planning, building and debugging Zoom integrations. Anthropic's GitHub repository `knowledge-work-plugins` holds the plugin at `partner-built/zoom-plugin`, and the relevant use-case document there is titled "In-Meeting Apps".